`platformSettings`, a query in the TRES MCP GraphQL API, returns a different scope depending on which arguments it receives. With no arguments it returns all stored platform settings. Given `platform` alone, it returns the platform-wide settings together with all per-wallet overrides for that platform. Given both `platform` and `internalAccountId` (the wallet's ID), it returns only the per-wallet override. Given `internalAccountId` alone, it returns all platforms for that wallet.